Collecting the files generated in a non-beta Claude API response means inspecting two kinds of result on each block in Java. One is the bash code execution result and the other is the code execution result, which `block.codeExecutionToolResult()` exposes and which should be checked too. The bash route has several steps, where `block` is a response block and `r` is the tool result taken from it:

```java
block.bashCodeExecutionToolResult()          // step 1: r
r.content().bashCodeExecutionResultBlock()   // step 2
// step 3: .content(), whose items each have .fileId()
```

The ids of the generated files come from those `.fileId()` calls.